**Q: I assumed Coinbase picked Claude just because it was available on the one cloud they use. Is that what happened?**

No. Cloud availability mattered, but it involved two platforms and was one of several reasons. Anthropic's case study says Coinbase chose Claude for its performance, multi-cloud flexibility and robust security features. Varsha Mahadevan, Senior Engineering Manager at Coinbase, said: "Claude outperformed all competitors in our internal tests, making it the top choice for our needs. Its performance and availability in AWS Bedrock and Google Cloud were key in our decision." That comparison is Coinbase's own claim about its internal tests, and the case study does not name the Claude model version that was tested.